Embroidery patterns at a sportswear company are laid out in an installed desktop application, one click at a time. A developer wants Claude to do the repetitive steps and has shortlisted Browser Use and Browserbase after seeing both named as partners.

Neither matches this job. The Browser Use driver and the Browserbase Stagehand driver are for the browser toolset, which works on webpages. A desktop application calls for the computer toolset, in beta in Claude Platform's Python and TypeScript SDKs. Through the computer use tool, Claude receives screenshots of a desktop and uses the mouse and keyboard, and a driver operates that desktop.

Two partners publish a driver for the computer toolset: Daytona and E2B. Daytona's driver is for the computer toolset, while E2B publishes drivers for both the browser and computer toolsets, which is relevant if the company later adds work on websites.